A day-one swap is the usual outcome when a newly available Claude model is confidently judged strictly better than what is already in production. "If we're confident the model is strictly better than what we have out there, we'll usually straight swap out on day one," Walden Yan told Anthropic, adding that implementation is attempted as soon as access arrives. Yan is co-founder and CPO of Cognition, and the product he was describing is the AI software engineer Devin.